**Q: I left `resource` out of my ID-JAG request in MCP Enterprise-Managed Authorization. Is that allowed, and what happens?**

Yes, `resource` is optional, but omitting it makes the outcome depend on the authorization server. The parameter carries the resource identifier of the MCP Server when the client requests an ID-JAG (Identity Assertion JWT Authorization Grant) from the enterprise identity provider.

- **Included:** the access token issued for that ID-JAG is audience-restricted to the MCP Server you named.
- **Omitted:** each authorization server decides for itself. It might, for example, use a default resource, or reject the request with the `invalid_target` error from RFC 8707.

If you want the access token restricted to a particular MCP Server, send `resource`.